**Q: Claude's variance commentary reads well, so I was going to skim the explanations and forward it. Is that enough of a review?**

No, and the explanations come last. Before using or sharing Claude's commentary, first match its total to the budget-vs-actuals export; if the two differ, ask Claude which rows it added up. Second, compare every figure with the export row it cites. Third, compare each explanation with the reason you already know for that variance. When you find a mistake, tell Claude in the same chat and ask it to correct the commentary. Sign-off belongs to you and your reviewer, such as your controller.